**Writing a find-and-replace script for our multi-cloud monorepo. Which Haiku 4.5 strings should it look for? We don't use Bedrock.**

Three spellings cover it, and every one of them turns into `claude-haiku-5-5`, the Claude Haiku 5.5 ID. Where each Claude Haiku 4.5 spelling appears depends on the platform:

| Platform | Claude Haiku 4.5 ID to replace |
| --- | --- |
| Claude API | `claude-haiku-4-5-20251001` or `claude-haiku-4-5` |
| Claude Platform on AWS | `claude-haiku-4-5` |
| Microsoft Foundry | `claude-haiku-4-5` |
| Claude Models on Google Cloud (Anthropic managed) | `claude-haiku-4-5-20251001` |
| Claude Models on Google Cloud (Google managed) | `claude-haiku-4-5@20251001` |

Have the script replace the whole string, including `-20251001` or `@20251001`, because the Claude Haiku 5.5 ID has no date suffix. Amazon Bedrock uses different, prefixed IDs for both models, so this table doesn't apply there.